**Why a Server Card's extension entry is displayed but ignored**

A card fetched over plain HTTP has its `extensionsInfo` entries shown in the MCP Inspector web client, yet none of them is used. The reason given is "Card fetched over HTTP". Four other reasons have the same effect: "Inline catalog entry", "Remote URL has unfilled variables", "Redirected from another origin" and "Card hosted on another origin". A Server Card is the JSON document that describes a remote MCP server, supported since Inspector 2.21.0. Each of these reasons accompanies the **Untrusted** badge in the **Extensions info** list.